Parallel Tool Use describes the case in which a single Claude API response holds several tool calls. The feature has execution semantics for those calls, and it comes with a condition: tool results must follow certain result-formatting rules for parallel calls to keep working. Developers who do not want several calls in one response can disable parallel calls.